**What happens on September 22, 2026 to per-user update filters?**

*Saw that date mentioned in connection with Compliance API chat listings. Should I abandon `user_ids[]` altogether?*

No, only one combination is affected. Sending `user_ids[]` together with any `updated_at.*` bound to List chats is deprecated, and after September 22, 2026 such requests are rejected with a 400 error. To follow a set of custodians (the named people whose chats you track) by update time, run the organization-wide walk instead: omit `user_ids[]`, set `order_by=updated_at`, and pick out the custodians' chats from the results. Each listed chat includes `user.id`, which gives you something to match on. The user-filtered listing stays useful in Claude Enterprise for exports ordered by `created_at`.